# Postmortem: three kinds of 400 error after switching to Claude Fable 5.2

**Summary.** A desktop-automation agent on the Claude API changed its model from Claude Fable 5.1 to `claude-fable-5-2`. Requests began failing with 400 errors for three unrelated reasons. All three were breaking changes announced at the November 9, 2026 launch of Claude Fable 5.2 and Claude Mythos 5.2, and they applied to both models.

**Cause 1: an edited prompt.** The agent rewrote its `system` prompt between turns and never set `prefix_mismatch_behavior`. With that setting unset, a request that failed the prefix check got a 400 on every account. The team had skipped the pre-switch step of checking whether code changes `system`, `tools`, or earlier messages.

**Cause 2: an old tool version.** The agent still declared `computer_20251124`. On these models, that earlier computer tool returned a 400 everywhere except Amazon Bedrock. The fix was to move to the computer use toolset.

**Cause 3: an advisor that wasn't accepted.** The advisor tool pairs an executor model with an advisor model. As executors, the 5.2 models accepted only Claude Fable 5.2 or Claude Mythos 5.2 as the advisor. The team's advisor was still Claude Fable 5.1, so those requests failed too.

**Why diagnosis was slow.** The service logged only the status code, so the failures looked alike. SDK error codes, added on November 4, 2026, put the API's error code, message, and details on each API error. Each code received its own exception class, or a constant in Go, so one cause could be handled without parsing the response body.

**Follow-up.** Update to the latest SDK version, which error codes required, and log the code, message, and details.